A ski resort's operations assistant reads lift-status data from internal MCP servers through an MCP tunnel in Claude Enterprise. Security asks the developer for evidence that outbound traffic really leaves through the company's HTTP forward proxy, and the developer has been digging through firewall logs to guess.

The tunnel client, the part of the tunnel stack that holds the connection to Anthropic, ships with a `doctor` command that reports how it connects. That report is the check for forward proxy use. On Docker Compose, the developer runs it in the deployment directory:

```bash
docker compose exec tunnel-client /tunnel-client doctor --config /etc/tunnel-client/config.yaml
```

The evidence is in the output: each of the two `relay.anthropic.com` hostnames must show a `path` line naming the forward proxy and an `auth` line beginning with `OK`. The direct route to Anthropic should stay open until both do.